**Q: I'm new to AI and saw "the bitter lesson" come up in a piece about Anthropic's security team. What does it mean, and why would security engineers care?**

"The bitter lesson" is a concept from AI research. Anthropic's article on its cybersecurity team describes it as the observation that encoding human-specific reasoning into models consistently underperforms compared to giving models general capabilities and letting them find their own approaches.

Jackie Bow and the team she leads, Anthropic's Detection Platform Engineering team, have been thinking about what that means for detection and response, the work of spotting threats and responding to potential breaches. The question matters for CLUE (Claude Looks Up Evidence), the platform they built, because they had to decide whether to prescribe Claude's investigation steps or give it tools and a goal.